**Where the second model's output ends up**

When Anthropic runs a second, stronger Claude model on its servers to guide the one handling your request, that model's output travels back in the API response. After the response, no server-side storage remains. This describes the advisor tool, a beta feature pairing an executor model with an advisor model. It counts as eligible for ZDR, short for zero data retention, though Covered Models are subject to restrictions.